**Q: If my discovery agent can't reproduce a bug, should it drop it?**

No. Anthropic's guide "Using LLMs to secure source code" (May 27, 2026) says findings the agent can't reproduce can still be reported, flagged as unproven, which keeps recall high (the share of real vulnerabilities that get surfaced). When you have a sandbox that can run the target, Anthropic does advise asking the discovery agent to build a proof of concept (PoC), such as a script, a crashing input, or a failing test. Building one helps the agent iterate and pin down the finding, and the artifact gives the verification agent concrete evidence to evaluate.